**Pulling every span for a session a user complained about**

*Support ticket: a user says their Claude Managed Agents session went sideways. I opened one trace and only see part of the story. How do I collect all of it?*

Search across traces and group by the `anthropic.session.id` attribute. A trace is the record of one request through your system, and a session's OpenTelemetry spans can be spread over several of them, for example when your application sends a later request from a new root trace.

With multiagent orchestration on, a session can also have several threads. Grouping by `anthropic.session.id` brings in the whole session with all its threads. `gen_ai.conversation.id` won't do that job, because it holds the session thread ID and returns just one thread.